Connect tokens and setup tokens, the two tokens of a Claude Enterprise MCP (Model Context Protocol) tunnel, keep working after the person who created or deployed them leaves the organization. Each type has its own remedy. A connect token that the person handled should be replaced. A setup token should be revoked by an Owner (Owner or Primary Owner role), after which the tunnel's certificate authorities (CAs) should be checked.